Preparing for a Salesforce pipeline review can mean working out what's open, what changed and which deal to discuss first. A plugin on the Claude marketplace is built around showing those three things. Its name is Sales Analytics Agent, and its listing opens with the line "Prepare for a Salesforce pipeline review."